**Service account endpoints in the Claude Admin API: which credentials do they take?**

Only one: an access token with the `org:admin` scope. The same restriction covers federation issuers and federation rules.

The Admin API as a whole accepts three credentials: that token, a Console Admin API key (prefix `sk-ant-admin...`), and a personal key or service account key scoped to the organization. Neither kind of key works on the service-account, federation-issuer or federation-rule endpoints.

Watch for a second limit in Claude Console organizations. Sensitive actions, such as inviting a member, also accept only the `org:admin` token by default. Check which endpoints your script calls before you choose its credential, and send the token in the `authorization: Bearer` header.